# Five mistaken beliefs about Claude Managed Agents event deltas

Event deltas preview an agent's response text on a Claude Managed Agents stream while the model is still generating. These assumptions about them are wrong.

**"The feature is generally available on the Claude API."** It is a beta there, under the header `managed-agents-2026-04-01`. It is likewise in beta on Amazon Bedrock, Claude Platform on AWS, and Claude Models on Google Cloud (Anthropic managed).

**"Previews are temporary, so the feature qualifies for Zero Data Retention."** Event deltas are not eligible for ZDR, apart from self-hosted Managed Agents under Legacy ZDR. Sessions hold state, and a transcript persists until you delete it.

**"All the deltas joined together equal the final message."** The guarantee is narrower. Joined in arrival order and keyed by `(event_id, index)`, they form a prefix of `content[index].text` in the buffered event, which is the complete event sent after the model request ends. Deltas might be shed under load, so the prefix can be shorter than the full text.

**"A Messages API stream parser will handle them."** The format is intentionally different, and such code needs changes. A previewed `agent.message` has a single `event_start` and then only `event_delta` events. Nothing marks the start or stop of a content block, and the previewed event has no stop event. The delta's type is `content_delta`, where the Messages API uses `content_block_delta`.

**"The stream URL can be pasted into a shell as it is."** The opt-in parameter `event_deltas[]` ends in `[]`, which is a shell glob pattern. Quote the URL when building the request in a shell. Writing the brackets as `%5B%5D` also works, as in `event_deltas%5B%5D=agent.message`.